The zero data retention (ZDR) status of Claude Managed Agents is "not eligible". That status covers its cloud sandboxes, the containers set up through `type: cloud` environments. One exception exists: self-hosted Managed Agents under Legacy ZDR. Self-hosted means that the sandboxes run on the developer's own infrastructure. Managed Agents is a beta feature, and its sessions are stateful, with transcripts that remain until deleted.